Getting old Text Completions code running again usually involves the model as well as the method. Porting `client.completions.create()` to `client.messages.create()` satisfies the `anthropic` Python SDK 1.x, but a retired Claude model such as `claude-2.x` or `claude-instant-*` answers with a 404 whichever SDK version sends the request. A pinned model that is still served stays. A retired one is replaced with `claude-opus-5-6`, and the prompt, written for completions, needs checking against it.

```python
client.messages.create(model="claude-opus-5-6", max_tokens=256, messages=[{"role": "user", "content": question}])
```